The `write:claude_tag` scope acts on channels, settings, and Bundles in the Claude Tag API, which manages Claude as a teammate in Slack. An Enterprise Admin API key holding it can set up and remove channels and change settings. For a Bundle, a named set of access Claude can use in a Slack channel or workspace, it can edit the instructions, repositories, plugins, credentials, and domains, and it can attach or detach the Bundle.